**Q: How can I see whether a Claude Desktop configuration update pointed our members' apps at a different server?**

Read the `endpoint_changes` array on the `claude_desktop_deployment_configuration_updated` activity in the Compliance API feed (`GET /v1/compliance/activities`). It lists the endpoint settings whose value the update added, changed or removed: the inference endpoint, identity provider endpoints, the telemetry collector, managed MCP servers, and banner links, both organization-wide and per group. Each entry has `setting` (the setting's path), `previous_host` and `host`:

```json
{"setting": "inference.baseUrl", "previous_host": "old.example.com", "host": "new.example.com"}
```

On the configuration's first version, the array lists every endpoint setting that the configuration states, so a long list there is expected.